The Supersei CRM connector, which lets Claude run a Supersei sales CRM workspace, has features for managers and for admins. Managers get three kinds of ready-made review: standup, end-of-day and weekly. Admins can manage the configuration of the workspace, which the listing spells out as pipeline stages, custom fields, scoring rules, roles, users and workspace settings.